Reading usage and estimated cost across several Claude for Government organizations with a key requires a setting that starts off. Once it is on, tenant administrators can create such keys. An organization is left out of what the keys read when the setting is saved as off for it, except where the tenant has locked it on, and its usage remains visible to tenant administrators regardless. The **Config** page lists this setting as **Tenant usage keys**.